To point a deal search at particular companies, a user of the private-equity plugin in Anthropic's anthropics/financial-services repository can supply a sector or criteria up front, such as 'industrial services in Texas $10-50M', the example given in the argument hint. Claude is instructed to work from those criteria if they are present. Without them, the instruction is to ask for sector, size, geography, and deal parameters. This input rule belongs to the `/source` slash command, and its file words it as follows:

```
If criteria are provided, use them. Otherwise ask the user for sector, size, geography, and deal parameters.
```